**Which course files arrive signed**

An online course builder has Claude produce diagrams, audio clips, and worksheets with the code execution tool. Its developer sees signed origin metadata on the SVG diagrams and MP3 clips, finds none on the PDF worksheets, and suspects a bug.

This is expected. On the Claude API, files that Claude produces in the sandbox get C2PA Content Credentials, a signed manifest in the file's metadata, when downloaded through the Files API, provided the format is supported. Supported formats include:

- Images: PNG, JPEG, GIF, WebP, TIFF, HEIC, AVIF, SVG
- Video: MP4, MOV
- Audio: MP3, WAV, FLAC, M4A

PDFs, text files, and office documents aren't supported formats for signing, so they go unsigned. A photo that an instructor uploads is stored as-is, and it keeps any Content Credentials it already had. The developer should not treat an unsigned worksheet as an error.